Apollo Skills is a plugin listed in the Claude plugin marketplace. It supplies agent skills for AI coding agents that work with Apollo GraphQL tools and technologies. The listing's own description calls the package "Apollo GraphQL agent skills for Claude Code," which identifies Claude Code as the coding agent that the skills are written for.